After a garden supply store ended its spring promotion, the planting-advice assistant made for it was no longer needed. The developer marked it as retired by adding "OLD" next to its ID in a team note.

Claude Managed Agents has an archive operation for this. Agents, the objects that hold a model, system prompt and tools, are persistent: they are created once and referenced by ID. In the Anthropic Go SDK, where Managed Agents lives under `client.Beta`, the method is `client.Beta.Agents.Archive`. It takes the context, the agent ID and an `anthropic.BetaAgentArchiveParams{}` value, which can be empty.

```go
_, err = client.Beta.Agents.Archive(ctx, agent.ID, anthropic.BetaAgentArchiveParams{})
if err != nil {
    panic(err)
}
```

The call returns two values. This code discards the first and checks the error. The store's cleanup script supplies the ID that was saved when the agent was created.